Svetlana is writing error handling for a service that reactivates disabled Claude API keys. Her first draft branches only on the HTTP status, and she notices that two different failures share status 400, so she can't tell them apart.

With the Claude API's Enable API Key endpoint (`POST /v1/organizations/api_keys/{api_key_id}/enable`), the specific reason sits in the response body, as the value of `error.details.error_code`. The listed codes are:

- `org_api_key_limit_exceeded` (HTTP 400)
- `workspace_api_key_limit_exceeded` (HTTP 400)
- `api_key_requester_unconfirmed` (HTTP 403)
- `sandbox_egress_restricted` (HTTP 403)

Her handler should read that field to distinguish the cases. It also needs a fallback branch, because this endpoint, like any method in the API, can return the general HTTP errors in addition to these four codes.